Checking only the single sign-on control of an organization still means downloading every Security posture result from Claude Platform's Compliance API. A filter in the query string gets the request rejected with 400, whatever the parameter is, and no per-control path or summary path exists to call instead. The selection happens in the client: fetch the response, then pick the entry whose `id` is `sso_enabled` out of the never-empty `controls` array.